**MCP Apps across hosts: one codebase**

An MCP App, the interactive UI that an MCP server renders inside a conversation, can run from one codebase in Claude and in other hosts that support MCP Apps. One thing still differs between hosts: the `ui.domain` value, in full `Resource._meta.ui.domain`, which sets the sandbox origin that the app is served from. Each host defines its own format for that field, so Claude's format is specific to Claude.